Staffing a small review rota is the next task for a translation agency that now supplies its own storage for Claude. The team lead needs to know what the reviewers will receive, since some translations run live and others go out in bulk submissions.

The agency's workspace is configured with Enterprise Frontier Safeguards (EFS), the Claude Platform option for bringing your own storage and doing your own review. In such a workspace, the agency's own team gets a Safety Case to review instead of Anthropic's team. Reviewers should learn how to review Safety Cases before Anthropic Human Review, the review done by Anthropic's approved staff, is turned off.

The bulk work is the gap. In workspaces that use EFS, the organization's team can't review Batch API requests. The lead plans the rota around Safety Cases and marks batch traffic as outside what the team can review.